**Two ways to use Agent Skills, one retention policy**

*First time using Skills, so forgive the basic question. I see a `/v1/skills` endpoint and also a `skills` option on messages. Is one of them better for data retention?*

Neither route has an advantage. Agent Skills on the Claude API are ineligible for zero data retention (ZDR) and for HIPAA readiness through `/v1/skills`, and equally so through `/v1/messages` with `skills`. The ZDR exclusion applies to Legacy ZDR and to Enterprise Frontier Safeguards ZDR, which is in beta. Skill data is retained according to Anthropic's standard policy.

A successful request says nothing about coverage, since you can't rely on the API to block an ineligible feature. Organizations with HIPAA readiness enabled shouldn't send protected health information (PHI) through Skills.